# Troubleshooting: the gateway connection check in Claude Tag won't run

**Where it appears:** the dialog for connecting a gateway on Claude Tag's **Federated agent access** page. Connecting a gateway runs a connection check, which relies on test tokens that Anthropic produces.

**Symptom:** "The check can't run right now. Try again later, or skip the check and record why."

**Cause:** Anthropic couldn't produce the test tokens. The fault is on Anthropic's side, and the message doesn't point to a problem with your gateway.

**Fix:** Let a few minutes pass, then click **Run check and connect** again.

**If the message persists:** you can connect without a passed check.

1. Select the **Skip the check** option.
2. Fill in **Reason for skipping**.
3. Click **Connect without the check**.

To get a passed check on record afterward, remove the gateway and reconnect it. Typing its address in again won't do that: entering a registered address normally reruns the check without changing the stored result, and then moves on to the bundle step.

**Related symptom:** "Too many checks in a short time." followed by a waiting time. Your organization ran the check too often in quick succession, so wait as long as the message says. The count covers every admin in the organization, which means a colleague's retries use up the same limit. Re-entering an address that is already registered counts as another check unless **Skip the check** is selected.

**Avoiding wasted checks:** to put a registered gateway into a bundle, go to its row in the **Gateways** table and click **Add to bundle**. On a row that is already in a bundle, the button reads **Add to another bundle**.